# Code review: inline tool definitions in a Python reporting agent

The agent calls `claude-opus-5-6` on the Claude API through the Python SDK's `client.beta.messages.create`, with `betas=["inline-tools-2026-09-15"]`. That beta lets a mid-conversation system message define a tool by value. The pull request appends this message:

```python
messages.append({
    "role": "system",
    "content": [{
        "type": "tool_addition",
        "tool": {
            "type": "tool_definition",
            "definition": {
                "name": "export_report",
                "description": "Export the finished report.",
                "input_schema": {
                    "type": "object",
                    "properties": {"title": {"type": "string"}},
                    "required": ["title"],
                },
                "defer_loading": True,
            },
        },
    }],
})
```

**The shape is valid.** `definition` accepts a regular `tools` entry, whether custom or an Anthropic-defined client or server tool, along with settings like `defer_loading` and `cache_control`.

**The mechanism is the wrong one here.** `export_report` is a fixed tool that the agent knows before its first request. Inline definitions are meant for tools that are unknown at that point or that change afterward. Please declare it in `tools` with `defer_loading: true` and offer it when needed:

```python
{"type": "tool_addition",
 "tool": {"type": "tool_reference", "name": "export_report"}}
```

**On the proposed cache breakpoint.** The description suggests adding `cache_control` to the definition and to the surrounding block. Only one of those places may have it, and it uses up one of the request's limited breakpoints. As written, the definition is deferred, and a deferred definition cannot carry `cache_control` at all.

**On the planned server tool.** The follow-up would define a dated server tool inline and send its beta header only on the turn that introduces it. The `inline-tools-2026-09-15` header does not replace a tool's own header. If the server tool requires one, it must be sent on every later request in that conversation too.